**Mapping a citation back to my result when tools and inline results are mixed**

*Turn one has two `search_result` blocks in the user message. Later, my tool returns one more. Claude's citation says `search_result_index` is 2. Which is that?*

It is the one your tool returned. In a `search_result_location` citation from the Claude Messages API, `search_result_index` is a 0-based integer that counts every `search_result` block in the request in order of appearance, across all messages and tool results. Your two inline blocks are 0 and 1, so the tool's block is 2. To resolve citations, walk the request's messages from the start, collect each `search_result` block into one flat list (including those inside tool results), and index into that list.